**Q: I keep seeing `@mcp.tool` on top of tiny Python functions. Where does Claude get the parameter info from if nobody wrote a schema?**

It comes from the function signature. In the MCP Python SDK, the `@mcp.tool` decorator works together with the type hints and the pydantic `Field` descriptions on the parameters, and the result is an automatically built tool schema that Claude can understand and use. Take this parameter, from example code written for version 1 of the SDK:

```python
doc_id: str = Field(description="Id of the document to read")
```

The hint `str` supplies the parameter's type, and the `Field` description explains what the parameter means. Because the SDK converts the signature into proper JSON schema, a few lines of decorated Python stand in for what used to be dozens of lines of hand-written schema definition.